**Is there a hosted version of the Agent SDK vulnerability finder?**

*Q: I read the Claude Cookbook tutorial where an agent hunts memory-safety bugs in C code and then triages them. Does Anthropic offer that as an actual product, or is it strictly build-it-yourself?*

A: There is a product. The vulnerability detection agent tutorial in the Claude Cookbook, published April 22, 2026, names Claude Code Security as the hosted version. It's a managed product running the same find-and-triage capability as the pipeline you would build with the Claude Agent SDK in Python. "Find" means reading source code to spot candidate vulnerabilities. "Triage" is the separate pass that re-verifies each finding and re-scores its severity. The tutorial's notebook is the do-it-yourself route to that capability, and Claude Code Security is the managed route.